`name` is the only required argument of `anthropic_beta_bedrock_memory_store`, the Anthropic Terraform provider resource for a memory store (a named container for agent memories) on Amazon Bedrock. It is a string of 1 to 255 characters and must not contain control characters. Uniqueness is not required, so two stores can share a name. The agent sees this value in any session that attaches the store.

```terraform
resource "anthropic_beta_bedrock_memory_store" "example_beta_bedrock_memory_store" {
  name = "User Preferences"
}
```